"It barely reasons, so it must be cheap," says a print shop's manager, looking at one short sentence of reasoning above each job quote. The quoting agent calls the Claude API from Python with `claude-opus-5-6`, a paper-stock lookup tool, and `thinking={"type": "adaptive", "display": "summarized"}`.

That sentence is a summary. Setting `display` to `"summarized"` gives thinking blocks text to print, but the summaries don't show what the thinking cost. Token counts do. One customer question can take several requests as Claude calls tools and reads results, and those requests together form one turn. To get a real figure, the developer totals `response.usage.output_tokens` across every request in the turn, and does the same for `response.usage.output_tokens_details.thinking_tokens` when the details are present. The second total is the part of the first that went to thinking.